**Q: I'm writing my first status line script for Claude Code. The JSON has a `context_window` object, but my token counts show zero when I start a session. Is something broken?**

Nothing is broken. Claude Code pipes JSON session data to your status line script on stdin, and the `context_window` object in it describes the live context window as of the most recent API response. Its two combined totals, `total_input_tokens` and `total_output_tokens`, are both `0` until the first API response has come back. A fresh session will therefore print zeros, and real numbers appear once a response arrives:

```bash
input=$(cat)
echo "$input" | jq -r '.context_window.total_input_tokens'
```